A terminal where `ANTHROPIC_`, `CMA_`, `SSL_CERT_`, or proxy variables are set is the wrong place to bring up a self-hosted Claude Managed Agents stack on Docker Compose. Switch to a terminal that has none of them. Also find out how the stack was originally started: if it used a `COMPOSE_FILE` value or `-f` options, reuse exactly those. With a clean terminal and matching file selection, you can run `docker compose up`.